Two months of testing, followed by a late September rollout on the condition that all went well, was the schedule a Claude case study gave for a lending tool it called early work. The tool is meant to augment the decisions of loan underwriters, and Chief Data Officer Sachi Shenoy said it "never replaces the human." It is the underwriting co-pilot that Pacific Community Ventures was building on Claude.